A label-printing service has an agent that manages shop templates. One of its tools reads a stored logo and hands the file back as a long base64 string, which is binary data encoded as text. Runs that use this tool sometimes end with `stop_reason: "refusal"`, even though the task is only resizing a text box.

The agent runs on Claude Fable 5.1, whose safety classifiers can block a request and report it with that stop reason. Tools that put base64-encoded data into the model's context can trigger false positives, meaning blocks on harmless work.

The recommended fix is removal. The developer should go through the agent's tool list, find each tool that returns base64-encoded data into Claude Fable 5.1's context, and take it out. If refusals persist afterward, two other known triggers are compile-check phrasing and lesser-known programming languages.